**Two groups of tools in the Brex integration for Claude: a comparison**

The Brex integration for Claude, listed in the Claude marketplace, provides ten tools. They divide into a group concerned with spending and a group concerned with people.

| Group | Count | Tools |
|---|---|---|
| Cards, expenses, limits, policy and reimbursement | 6 | `get_card_by_id`, `list_my_cards`, `list_my_expenses`, `list_my_limits`, `get_expense_policy`, `get_reimbursement_payout_date` |
| User lookup | 4 | `get_user_by_id`, `get_user_myself`, `list_users`, `list_users_by_name_or_email` |

The spending group is the larger of the two. Cards are the only subject in it with two tools, `get_card_by_id` and `list_my_cards`. Expenses, limits, the expense policy and reimbursement payout dates have one tool each. Three of its six names begin with `list_my_`.

The user group has four tools, evenly split between two `get_` names and two `list_` names. One name refers to an ID, one to "myself", one to a name or email, and `list_users` carries no qualifier.

The two groups serve the purposes that the Brex listing states. According to the listing, finance teams that connect Brex to Claude can monitor compliance and run powerful queries. Employees, it says, receive personalized memo guidance, policy answers and status updates.